**Q: To get monthly active users per group from Claude's user analytics, should I add up 30 daily `distinct_user_count` values?**

No, request the whole range instead. In the beta List User Activity endpoint (`GET /v1/organizations/analytics/users`; Claude Enterprise plan, `read:analytics` scope), `distinct_user_count` is the number of distinct active users that a row represents. In date-range mode, which `starting_date` turns on, it is recomputed as an exact distinct count of the group's active members over the requested window, never a sum of per-day values.

```bash
curl -G https://api.anthropic.com/v1/organizations/analytics/users \
    --data-urlencode 'starting_date=2026-09-01' \
    --data-urlencode 'ending_date=2026-10-01' \
    --data-urlencode 'group_by[]=rbac_group_id' \
    -H 'anthropic-version: 2026-10-21' \
    -H "Authorization: Bearer $ANTHROPIC_API_KEY"
```

The field is set only for grouped rollups (`group_by[]`) and is null on per-user rows. Someone who held several RBAC groups counts in each, so group rows can sum above organization totals.